**Managed Agents deployments and environment variable credentials from Java**

Deployments in Claude Managed Agents became supported in Java on 2026-06-09, and environment variable credentials became supported alongside them. Two Java SDK releases share that date, so the number matters: these two features came in version 2.40.0 of the Anthropic Java SDK, not in 2.39.0.